**Question:** Long report, no time. Can Claude shorten it?

**Answer:** Yes. Summarizing text is something Anthropic's Claude is great at: it produces concise summaries of long material. A report counts as a document, and documents are one of the kinds of text it handles, along with long articles, news stories, conversations, and even books. The same approach that works for your report also works when you want the gist of a lengthy news story or need to catch up on a long conversation. Ask Claude for a concise summary of the text.